The pitch-deck skill in anthropics/financial-services opens its workflow with a decision tree that sorts a request into one of three task types. Populating an empty template with source data follows the skill's Template Population Workflow. Editing slides that are already populated means extracting the current content, modifying it and revalidating. Fixing formatting issues on existing slides means consulting the skill's "Common Failures" table and applying targeted fixes. The skill, part of the pitch-agent plugin, works on investment banking pitch deck templates in PowerPoint.